**Q: I have an MCP server that runs on my own computer, and I'd love to try it with Claude. Is there a Claude app that works with that kind of setup?**

Claude Desktop does. A server for the open standard MCP that runs on your own computer is called a local MCP server, and Claude Desktop can be used with local MCP servers. The place to begin is the Claude Help Center article "Getting Started with Local MCP Servers on Claude Desktop," found in the Desktop extensions group of the Claude Desktop collection. If you don't have the app yet, "Install Claude Desktop" is in the General group of that collection.